**I uploaded some data files to a project in Claude. Can code on my lab's server use them, or do I have to move them over by hand?**

Claude can do the copying if two conditions hold. You need to be chatting in that project, and the server needs to be a Linux machine connected to Claude Science with remote control, the connection you set up by running one command on the machine. Claude can then copy files uploaded to the project onto that machine, so code running there can use them.

Data that already sits on the server doesn't need uploading. Name its folder when you ask for an analysis.